A team building a code-repair bot on the Claude API ran its 20-task eval once with a cheaper model and effort setting. The score landed one point above the minimum the team had set, and someone posted "it passes" in chat.

One run with that margin is weak evidence. In a measured Claude cost migration on a frontier-hard eval, a configuration scored 11 of 20 on the selection pass, one point over the quality floor. Three fresh confirm runs of the identical model and effort then scored 11, 6 and 11. Nothing changed between them, yet one run drew a 6.

The team should measure its noise bar, the swing across repeat runs, before searching. Whenever a candidate's margin over the floor falls inside that bar, it needs a second run before being treated as the configuration to beat.